The file `.github/ISSUE_TEMPLATE/bug_report.md` in the GitHub repository anthropics/claude-code-action is that project's bug report issue template. Its front matter names it "Bug report" and attaches the label `bug`:

```yaml
---
name: Bug report
about: Create a report to help us improve
title: ""
labels: bug
assignees: ""
---
```

Below that header, the template prompts the reporter for a description of the bug, the steps that reproduce the behavior, and what they expected to happen. Screenshots are requested if applicable, and a final heading collects any other context about the problem.